Installing the same skill or plugin twice, and then keeping two copies in step, is the work that Anthropic says users are spared when they use both claude.ai and the terminal. The mechanism behind this is Claude Code's sync with claude.ai: whatever skills and plugins are enabled on the account carry over to terminal sessions of Claude Code, on the condition that those sessions are signed in with the same account.